An audiobook studio's agent asks to run a command that encodes the chapters listed in a manifest file. The engineer checks the manifest, sees twelve chapters, takes a phone call and then confirms. The job encodes fifteen.

Async tools in Claude Managed Agents (beta, header `managed-agents-2026-04-01`) explain the mismatch. The agent calls tools from scripts, and other calls can run while one waits for confirmation. Those calls can change files, the shell's working directory and its environment variables. A confirmation covers the call's input, here the command itself, and not the files or shell state that the call reads when it finally runs.

The engineer should read a confirmation as approval of the input alone, and expect that a file name, a relative path or a variable in the command may lead to something different by then. For a risky step, the studio's own code can take the values from the studio's records.